Ferry passengers type things like "move my car to the later crossing," and the operator's prototype answers with a friendly paragraph. A second script then scans that paragraph to guess which booking change was meant.

Tool use on the Claude API replaces the guessing with a contract. The ferry application specifies which operations exist, such as changing a crossing, and what shape their inputs and outputs take. Claude determines when and how to call them. Under this contract, Claude behaves less like a text generator and more like a function that the application calls.

Claude never runs the change itself. It emits a structured request, which for a tool the operator defined is a `tool_use` block holding the tool name and a JSON object of arguments. The ferry's code performs the operation, and the result flows back into the conversation.